**Q:** Looping over `message.Content` in the Anthropic Go SDK, each element looks like one big struct with fields for every kind of block. Is that a bug? How do I branch on what it really is?

**A:** That's the intended design. In responses, the Go SDK models a union (a value that can be one of several variants) as a flattened struct holding all possible fields from each object variant. To get a specific variant, call the matching `.AsFooVariant()` method, where `FooVariant` stands for the variant's name, or call `.AsAny()` if the union has that method. With content blocks:

```go
for _, block := range message.Content {
	if textBlock, ok := block.AsAny().(anthropic.TextBlock); ok {
		fmt.Println(textBlock.Text)
	}
}
```

For several variants, a type switch fits, shown here on an example `Dog`/`Cat` union:

```go
switch variant := animal.AsAny().(type) {
case Dog:
case Cat:
default:
	panic("unexpected type")
}
```